**Q: Several mock docs are relevant to one briefing in the agent-sdk-workshop Chief of Staff breakout. Can I tell the agent which comes first?**

Yes, by adding prioritization to the system prompt in `config.py`. The Chief of Staff breakout in Anthropic's agent-sdk-workshop suggests this line as an example:

```text
When multiple docs are relevant, lead with the one the exec hasn't seen yet.
```

The mock documents include board pre-read questions, a Q1 priorities draft and account notes for a customer call, and this instruction gives the agent a criterion for ordering them. Prioritization is one of three suggested prompt changes, alongside output structure and guardrails. Run the agent after the edit and check what it leads with.